**Q: What do I actually get back from WebMCP Evaluator?**

You get a build plan in three parts. WebMCP Evaluator, a plugin in the Claude marketplace, reviews one public HTTPS page for AI agent readiness and organizes its plan this way:

1. **Registered tools** covers the WebMCP tools that the page already registers.
2. **Recommended tools** covers tools to add.
3. **Do-not-expose list** covers actions that agents must not be given.

The first part deals with what exists on the page now, the second with what to build, and the third with what to keep away from agents. According to the plugin's listing, the plan is based on the reviewed page's own content.